Higgsfield Supercomputer is a part of Higgsfield AI, the AI creative production platform listed on the Claude Marketplace. It is powered by Claude. The listing gives it two roles: helping users work through creative decisions and helping them put their ideas into production.